Pulling reports, cross-referencing systems and reconstructing context are the chores that Orion says come before every client touchpoint. Orion's proposed alternative is that advisors and their teams simply ask Claude. Advisors, advisory teams and operations staff who would rather spend their time advising than assembling information are the intended users of the product behind this claim, the Orion plugin for Claude, which works with Orion Connect and Redtail.